Ahead of a client review, an advisor can have Claude assemble an agenda and talking points along with a snapshot, relationship signals, open items, planning topics and a review of the portfolio. All of these go into one client review prep document. In Claude for Financial Advisors, the Anthropic plugin for Claude Cowork, the skill that produces it is `/pre-meeting`.